**Q: First RFP ever. Should pricing come first?**

No. The proposal-builder skill in Anthropic's Small Business plugin treats RFPs, RFQs (requests for proposals or quotes) and solicitations as compliance documents before pricing documents, since "a perfect price on a non-compliant response loses." It has Claude extract in this order:

1. **Submission mechanics:** deadline, format, page limits and delivery method. Miss one and nothing else matters.
2. **Mandatory qualifications:** licenses, bonding, insurance limits, certifications and past-performance minimums.
3. **The actual scope of work.**
4. **Evaluation criteria and their weights**, which show what the response should emphasize.
5. **Terms that carry cost:** liquidated damages, retainage, payment timing, warranty length and prevailing wage.